**Copying our system prompt and skills over untouched**

*They took months to polish on Claude Opus 5, and a newer model should only follow them better. Any reason to reopen them, or our effort setting, for Claude Fable 5.2?*

Yes, reopen both. System prompts, skills and other instructions designed for earlier models need a review when you carry them to Claude Fable 5.2. Treat effort the same way: rerun your effort sweep, comparing the levels on your own evals, instead of reusing the Claude Opus 5 choice. Claude Fable 5.2 supports all five effort levels and defaults to `high`. Finish by measuring cost and latency again. Prices differ too, at $8 USD input and $40 USD output per million tokens versus $5 USD and $25 USD on Claude Opus 5.